# Troubleshooting: the Claude Code Bash sandbox will not start, or behaves differently

**Symptom: on Ubuntu, the sandbox fails at startup.**
On Linux, bubblewrap is the program that starts the sandbox, and Ubuntu's AppArmor restriction on user namespaces can keep it from doing so. Claude Code 2.1.310 (October 23, 2026) improved both `/sandbox` and the sandbox startup warning for this case. They began naming the AppArmor restriction and explaining how to lift it. On that version or later, run `/sandbox` and follow the instructions it gives.

**Symptom: a command excluded from the sandbox asks for permission to write.**
Settings can exclude certain commands from the sandbox, and the sandbox has a write list of paths. Claude Code 2.1.309 (October 22, 2026) changed what happens when the sandbox is enabled but cannot run: excluded commands began asking before they write to those write-list paths. The release also refused the unsandboxed fallback in that situation. The prompt therefore points to a sandbox that is switched on yet unable to run, and on Ubuntu the AppArmor restriction above is one cause worth checking.

**Symptom: creating a worktree in a partial clone begins with a fetch.**
A partial clone is a git clone that leaves out some objects and normally retrieves them when needed. Version 2.1.309 changed worktree creation and reuse so that git no longer fetches objects on demand. The change covered two kinds of repository: ordinary clones, and partial clones with a Bash sandbox configured. In the second kind, Claude Code fetches the objects first. An up-front fetch in a sandboxed partial clone is the intended behavior from that release onward, not a fault.